A mobile developer, Yuto, is looking at his screen of running Claude Code tasks when he remembers a conversation from last week about push notifications in the same project. He wants to browse his earlier conversations without leaving that screen.

He is in agent view, the research-preview feature that `claude agents` opens to manage background sessions, and it has a picker for this. Starting in Claude Code v2.1.212, typing a bare `/resume` in agent view opened a picker of past sessions. The picker covers the repository that agent view was opened from, so Yuto should launch `claude agents` from his mobile app's repository and then type the command with nothing after it:

```text
/resume
```